Marcus handles customer service for a small furniture brand whose store uses Redo. A customer's return of two lamps is stuck, and he can't tell why it won't go through. Another return was closed too early and needs to be opened again.

Both problems belong to redo-process-return, a skill included in the Redo plugin on the Claude marketplace. It is for use when a Redo merchant wants to accept, reject, refund, restock, approve, close or reopen a return, or asks why a return can't be processed. The skill covers finding the return and confirming each item.

In Claude, with the Redo plugin added, Marcus could ask why the lamp return can't be processed and ask to reopen the closed one. Questions about store numbers, such as return rates, go to the plugin's other skill, redo-analytics.